A retired teacher in Valencia has inherited a flat and wants to know which insurance might suit her, but policy documents are hard for her to follow. One option is ARAG Spain Insurance Products, a connector listed in the Claude marketplace. A connector brings an outside service into a conversation with Claude. This one helps users discover which ARAG insurance products in Spain may fit their needs and understand the protection in plain language.

She adds it with the "Add to Claude" link on the listing and then asks her questions in the conversation. Before doing so, she checks who runs it. The connector is published and operated by InfiniteWatch, and it does so with ARAG's authorisation. The name on the products is ARAG's, while the company that operates the connector is InfiniteWatch.